**Adding a memory to a memory store, or listing the memories it holds**

Putting a new memory into a store and listing a store's memories both start from the store's ID, and both target /v1/memory_stores/{memory_store_id}/memories. Adding uses POST and gives back a `BetaManagedAgentsMemory`; listing uses GET and gives back a `BetaManagedAgentsMemoryListItemsPageCursor`. With the Anthropic TypeScript SDK, these beta operations are the `create` and `list` methods of `client.beta.memoryStores.memories`. In this code `client` is the SDK client, while `params` represents the request parameters.

```ts
// POST /v1/memory_stores/{memory_store_id}/memories
client.beta.memoryStores.memories.create(memoryStoreID, { ...params });
// GET /v1/memory_stores/{memory_store_id}/memories
client.beta.memoryStores.memories.list(memoryStoreID, { ...params });
```